# How to start your own desktop driver for Claude in Python, one tool at a time

These steps apply to the computer toolset, which is in beta in the Claude Python SDK. A driver is a subclass of `BetaAbstractComputerToolset20260801` that operates a desktop for Claude.

1. **Check for an existing driver.** Begin with a partner's driver. If you write your own, read the `computer-toolset` example in the claude-quickstarts repository. It is minimal, exists in Python and TypeScript, controls a desktop over VNC, and isn't production code.

2. **Import from two modules.** Results and the call context live in one, inputs in the other.

```python
from anthropic.tools.computer import (
    BetaAbstractComputerToolset20260801,
    BetaComputerCursorPositionResult,
    BetaScreenshotResult,
    BetaToolsetCallContext,
)
from anthropic.types.beta import (
    BetaComputerCursorPositionInput,
    BetaComputerKeyInput,
    BetaComputerLeftClickInput,
    BetaComputerScreenshotInput,
    BetaComputerTypeInput,
)
```

3. **Add the two tools that observe.** `self.display` is your own desktop wrapper. The screenshot is base64 PNG data, and it defines the coordinate system: positions from Claude are pixels in that image.

```python
def screenshot(
    self, context: BetaToolsetCallContext, input: BetaComputerScreenshotInput
) -> BetaScreenshotResult:
    return BetaScreenshotResult(data=self.display.png_base64(), media_type="image/png")

def cursor_position(
    self, context: BetaToolsetCallContext, input: BetaComputerCursorPositionInput
) -> BetaComputerCursorPositionResult:
    x, y = self.display.cursor()
    return BetaComputerCursorPositionResult(x=x, y=y)
```

4. **Add the click.** `left_click` has the same `(self, context, input)` shape and returns `None`, which Claude reads as "Clicked." Handle both forms of `input.coordinate`: `[x, y]`, or `None` for a click at the cursor. `input.text` names a modifier to hold, for instance `"shift"`.

5. **Add the keyboard last.** `type` enters `input.text`, and `key` presses `input.text` as many times as `input.repeat or 1`. Once either method exists, the constructor demands a `confirm` approval callable unless `configs` turns the tool off.